**Consent for a marketplace `credentialHelper`**

`credentialHelper`, the `allowedPluginMarketplaces` field that names a token-printing executable in Claude Desktop on 3P (third-party deployments), is marked as requiring consent. A value that a bootstrap server delivers applies only after the user approves it, unless machine-scoped device management set that server's address. The `trustBootstrapDelivery` key overrides that default. No approval is needed for a value set in an MDM profile, the local configuration file or the Enterprise Admin Console.